**Q: What comes back from StockPilot's forecaster subagent, and what if the output is garbled?**

According to the `forecasting` skill in Anthropic's StockPilot workshop, the `forecaster` subagent returns JSON with four fields, `{forecast_qty, confidence, method, flags}`. The skill's worked example shows one such response:

```json
{"forecast_qty": 2100, "confidence": 0.41, "method": "baseline_mean_no_comparable_promo", "flags": ["promo_uplift_uncertain"]}
```

The main agent is told to parse this strictly. If the JSON is malformed, the skill says "that's an error, not something to guess around", so the main agent is not supposed to infer what the forecaster probably meant.